**Claude Fable 5.1: four prompt-side prices**

Claude Fable 5.1 produced these prompt-side costs at list prices for a single Messages API request on a cached conversation of about 101,000 tokens, in Anthropic's October 2026 test:

| Change | Cost (USD) |
| --- | --- |
| System prompt edit | $1.26 |
| Top-level effort change | $1.02 |
| Mid-conversation system message | $0.026 |
| Per-message effort change | $0.025 |

On the Claude API, a system prompt edit on a request that sends an earlier thinking block back can also get a 400 error on Claude Fable 5.1.